# Design note: keeping a local table of Connector Request Blocks

**Goal.** Mirror a Claude Enterprise organization's Connector Request Blocks in an admin tool, using List Connector Request Blocks (`GET /v1/organizations/connector_request_blocks`) from the Claude API's beta Connectors API. Each block prevents members from asking for one directory connector in claude.ai.

**Key.** A block carries no ID, so the table is keyed on `directory_connector.id`. That value is the tagged ID of the directory listing and starts with `mcpd_`. Since it is the same for every organization, a table covering several organizations also needs an organization column in its key. It should not be joined to the `mcpsrv_` ID of an enabled connector, which is a distinct identifier.

**Where rows come from.** The tool reads the block list directly and does not infer blocks from Connector Requests. Blocks are independent of a request's `status`, and one may exist for a connector nobody has asked for.

**Columns.** The response has `data`, an array of `BetaConnectorRequestBlock` objects, and `next_page`. Each block supplies `type` (always `connector_request_block`), `created_at` and `directory_connector`.

**Timestamp label.** The RFC 3339 `created_at` value is shown as "last set", not "first set". It moves when an owner again declines the connector with a block in claude.ai. It stays unchanged when the API sets a block that is already present, so it cannot confirm that a repeated API call ran.

**Paging.** The default `limit` is 20, with a minimum of 1 and a maximum of 1000, and the sync asks for 1000. While `next_page` is a string, the sync passes it as `page` on the next request without parsing it, because the cursor is opaque.